**Pass the whole block, reuse its id (Python SDK)**

When Claude requests a file operation through the Claude API text editor tool (`str_replace_based_edit_tool`), one content block provides both the work to do and the identifier for the answer. The block goes unchanged to the developer's handler, which runs the command, and its `id` labels the outcome:

```python
for content in response.content:
    if content.type == "tool_use":
        result = handle_editor_tool(content)
        tool_result = {"type": "tool_result", "tool_use_id": content.id, "content": result}
```

Here `response` comes from `client.messages.create`. Blocks of other types, such as text, are skipped by the `if`, and the finished dictionary is the `tool_result`.